A `list()` call in the Anthropic Python SDK returns an object that can be iterated directly, and doing so auto-paginates: the loop moves through every page of results without extra code. This holds for any `list()` call, not just one resource. The object also has a `.data` attribute, but that contains one page only, so code that wants the full set should not index into it.

```python
import anthropic

client = anthropic.Anthropic()

# Loops across all pages of Claude Message Batches
for batch in client.messages.batches.list(limit=20):
    print(batch.id)
```